A support lead messages `@Claude` privately in Slack every morning, and it reads from the tools he connected on claude.ai. Later he opens a conversation with Claude and two teammates, expecting identical behavior because both are direct messages.

Claude Tag treats the two differently. A one-to-one DM with a user who has connected a Claude account runs on that user's own claude.ai account, with their personal connectors, and bills to their seat. In a group DM, Claude acts with its own service accounts, uses the connections an admin set for the workspace and the organization, and bills the organization. His personal connectors are usable there only for a task he asks for, after he allows it.

One detail matches in both places: the Claude GitHub App authors pull requests. For personal tasks under his own identity, he should stay in the one-to-one DM.